# What the Anthropic Java SDK Needs from Its Surroundings

An application that embeds the Anthropic Java SDK also takes on a JSON library and an HTTP layer, and its build may run ProGuard or R8 over the result. The three are flexible to different degrees.

JSON handling rests on Jackson, which performs both serialization and deserialization. The SDK brings in Jackson 2.19.4 unless the build says otherwise, and any release from 2.13.4 upward is compatible. Compatibility does not mean freedom from defects: some bugs in older Jackson versions affect the SDK, and because it does not work around all of them, upgrading Jackson is the expected remedy.

A runtime check enforces the version requirement. When a Gradle or Maven configuration replaces the default with an incompatible Jackson, the SDK throws an exception. `AnthropicOkHttpClient` and `AnthropicOkHttpClientAsync` both offer `checkJacksonVersionCompatibility` to turn the check off, meant for a developer who saw the exception and is certain that the version is compatible. Correct behavior is not guaranteed afterward.

The HTTP layer is fully replaceable. The core logic sits in `anthropic-java-core`, which does not depend on OkHttp, the SDK's default HTTP library. A team with its own transport depends on `anthropic-java-core` in place of `anthropic-java`, writes a class implementing the `HttpClient` interface, and constructs `AnthropicClientImpl` or `AnthropicClientAsyncImpl` with it.

That same core artifact answers the ProGuard and R8 question. The SDK uses reflection, and it remains usable with both tools because `anthropic-java-core` includes a configuration file of keep rules. Detection should be automatic, with manual copying of the rules as the fallback.